Short-term API key lifetime on Claude Platform on AWS defaults to 12 hours and cannot exceed that. These keys are tokens generated from AWS credentials, and each one is capped at the smallest of three values: the duration you requested, the expiry of your AWS credentials, and 12 hours. Credentials with one hour left, for example, yield a token that lasts at most one hour. The SDK performs no automatic refresh. After expiry, generate another token and construct a new client with it.